**Since the worker runs on my own machine, isn't "read-only" for a memory store just a client-side convention? What does the agent get back if it tries to write? (Self-hosted Claude Managed Agents.)**

It's enforced in two places. Inside your sandbox, when a store is attached with `access: "read_only"`, the `write` and `edit` tools refuse any change under that store's directory and return a tool error. Those refusals are the only memory errors that ever reach the agent; mount and background-sync failures are logged by the worker instead.

On Anthropic's side, the memory-store endpoints reject writes made with the session's `secret`, the per-session credential on the work item. One local gap remains: `bash` can still modify the files on disk, but those edits never sync and the next remote change replaces them.